Priya, a platform engineer at a logistics firm, runs agent sessions on her company's own machines. One job seems stuck. She has the IDs of the job and its environment, and she wants the full record of that single job rather than a guess from her worker's logs.

The Claude API's Get Work Item endpoint does this. A work item is a unit of work in a self-hosted environment, and this beta endpoint retrieves detailed information about one specific item:

```
GET /v1/environments/{environment_id}/work/{work_id}
```

Both path parameters are strings: `environment_id` identifies the environment and `work_id` identifies the item. Priya substitutes her two IDs, sends the header `anthropic-beta: managed-agents-2026-04-01`, and authenticates with a Claude API key. The endpoint rejects the environment key and the work item's `secret`.